**Q: For a big project in a Ralph loop, I assume it's better to split the work into stages and drive it with tests. Is that the recommended approach?**

Yes, the README for the Ralph Loop plugin for Claude Code recommends both. Under incremental goals, it replaces "Create a complete e-commerce platform." with three phases that each include tests: user authentication, product catalog and shopping cart. Under self-correction, it suggests a test-driven development (TDD) prompt, where failing tests are written before the feature. The last step outputs the completion promise, the phrase that signals completion:

```markdown
Implement feature X following TDD:
1. Write failing tests
2. Implement feature
3. Run tests
4. If any fail, debug and fix
5. Refactor if needed
6. Repeat until all green
7. Output: <promise>COMPLETE</promise>
```